Prompt caching, which lets Claude Platform requests reuse repeated context, produced these ratios of uncached to metered cost when Anthropic re-priced its SWE-bench Pro runs over 478 problems:

| Model | Effort | Factor |
| --- | --- | --- |
| Claude Opus 5.5 | `low` | 2.4 |
| Claude Opus 5.5 | `medium` | 3.3 |
| Claude Opus 5.5 | `high` | 3.8 |
| Claude Opus 5.5 | `xhigh` (one run) | 5.4 |
| Claude Sonnet 5.5 | `medium` | 2.4 |
| Claude Sonnet 5.5 | `high` | 3.1 |

The Sonnet 5.5 rows price cache reads at $0.10 USD per million tokens. At the $0.20 USD launch price, `high` gives 2.8.